Whenever production throws an error, Farid copies the log out of Sentry, hunts through Slack for related discussion, and pastes both into Claude Code. Half of his debugging time goes to carrying text between windows.

MCP servers remove that step. An MCP server connects Claude Code to an existing tool, so that Claude can search Slack, run BigQuery, grab Sentry logs and more. There are two ways for Farid to add one. The first is the `claude mcp add` command in the CLI. The second is the `"mcpServers"` block in `settings.json`.

After he adds servers for Sentry and Slack, he can ask Claude Code to grab the logs and search the Slack conversations itself, instead of pasting them in. Plugins, which `/plugin` opens the way to, can also bundle MCPs along with skills, agents and hooks.